Go field names like `DemoRequested` and JSON keys like `demo_requested` are spelled differently, and a struct used to describe Claude's JSON reply lists both. When you rely on the Claude Go SDK's beta support for passing a struct as a structured outputs schema (via `client.Beta.Messages.New`), write each field with its type followed by the key:

```go
PlanInterest  string `json:"plan_interest"`
DemoRequested bool   `json:"demo_requested"`
```

The SDK builds the schema from the struct and unmarshals Claude's response into it. The backquoted annotations on those two lines are the struct's `json` tags.